Estimating spend on the Claude API starts with base prices per million tokens (MTok), quoted separately for input and output. Among the latest models, the lowest figures, from $0.10 input and from $0.50 output, belong to Claude Haiku 5.5; these two are starting prices. The $2 input and $10 output tier is Claude Sonnet 5.6. Paying $4 and $20 buys Claude Opus 5.6, and the $8 input, $40 output tier is Claude Fable 5.2.